Organization settings > Artifacts (claude.ai/admin-settings/artifacts) is where Owners and Primary Owners on Team and Enterprise plans turn Claude Motion, the beta animation feature, on or off for their organization. The default is on for Team and off for Enterprise. Enterprise owners have one more control: they can limit Claude Motion to specific groups by using custom roles.